**Handing a task to Claude from Slack**

Teams that discuss work in Slack can get a task done in the thread or channel where it came up. A teammate tags Claude, which then does the work in that spot, drawing on what was said in the conversation and on whichever tools an admin has connected. The product that places Claude inside a Slack workspace this way is Claude Tag.